**Worked example: reading token usage across a Messages API tool call**

A developer sends `claude-opus-5-6` the question "What should I pack for Lands End today?" through the Claude Messages API, along with one tool, `get_weather`. Claude calls the tool, the developer's code returns the forecast, and Claude answers. Both responses report token counts in a `usage` object.

The first response stopped to call the tool and reported `"usage": { "input_tokens": 610, "output_tokens": 74 }`. The second response carried the answer:

```json
{
  "id": "msg_018gCsTGsXkYJVqYPxTgDHBU",
  "role": "assistant",
  "content": [{ "type": "text", "text": "Bring a windbreaker, sunglasses, and water." }],
  "model": "claude-opus-5-6",
  "stop_reason": "end_turn",
  "usage": { "input_tokens": 720, "output_tokens": 41 }
}
```

Input went from 610 tokens to 720, a rise of 110. The structure of the second request explains the growth. It sends everything from the first request again, namely `model`, `max_tokens`, `tools` and the user's question. It then adds two messages: an `assistant` message with the first response's content, and a `user` message with the forecast that the tool produced. Billing for the second request covers the tool definition, the question, the tool call and the tool result.

The final response shows the shape of a finished answer. Claude's reply sits in a `text` content block, surrounded by `id`, `role`, `model` and `usage`. Its `stop_reason`, the field that explains why Claude stopped, is `end_turn`, so no third request follows. The numbers 610 and 720 belong to this one exchange and are not fixed costs.